**How to adapt Claude Code to a screen reader, vim habits and a corporate launcher**

These steps use options that Claude Code, Anthropic's terminal coding tool, gained in versions 2.1.208 to 2.1.211.

**1. Turn on screen reader mode.** Version 2.1.208 added this opt-in mode, which renders output as plain text for screen reader users. Any one of three methods enables it. Run the flag:

```bash
claude --ax-screen-reader
```

Set the environment variable:

```bash
CLAUDE_AX_SCREEN_READER=1
```

Or add the key to settings:

```json
"axScreenReader": true
```

From version 2.1.210, the mode also announces permission mode changes aloud when you cycle modes with Shift+Tab.

**2. Adjust vim mode.** To leave insert mode with a two-key sequence such as `jj`, use the `vimInsertModeRemaps` setting, added in 2.1.208, which maps such sequences to Escape. Version 2.1.211 made `s` (substitute character) and `S` (substitute line) work in NORMAL mode, as they do in vim.

**3. Route processes through a required launcher.** If your company requires a wrapper executable, use `CLAUDE_CODE_PROCESS_WRAPPER`, introduced in 2.1.208. Agent view and the background service honor it by running every self-spawn, meaning each time Claude Code launches itself, through that wrapper.

**4. Write large numbers in a readable form.** Integer environment variables, the kind that hold timeouts, token budgets and retry counts, were updated in 2.1.211 to accept scientific notation and digit separators. A value can be spelled `1e6` or `64_000`.